**Any way to stop Claude Code from starting a login shell when it runs bash commands?**

Use the `CLAUDE_BASH_NO_LOGIN` environment variable, which Claude Code 1.0.124 added on September 25, 2025. Setting it to `1` or `true` skips the login shell for the BashTool, the tool through which Claude Code runs shell commands. For example, to set it for one launch from your shell:

```
CLAUDE_BASH_NO_LOGIN=1 claude
```

The value `true` works in place of `1`. Installations older than 1.0.124 predate the variable, and `claude --version` tells you which version you have.